To show Claude's answer while it is still arriving, a Swift app reads a series of partial results. Every one of them is cumulative, meaning its `content` holds the response so far and not only the newest piece. With the Claude for Foundation Models package, in beta for iOS 27, macOS 27, visionOS 27 and watchOS 27, this series of snapshots comes from calling `streamResponse(to:)` on the session. The `auth` value below is the app's credential.

```swift
let model = ClaudeLanguageModel(name: .sonnet5, auth: auth)
let session = LanguageModelSession(model: model)

let stream = session.streamResponse(to: "Plan a 4-day trip to Buenos Aires.")
for try await partial in stream {
  print(partial.content)
}
```